A crossword publisher scores its clue-writing assistant against the same word list every Friday. The scores drift from week to week, and the developer eventually notices that colleagues have been editing the assistant's instructions between runs.

The test script starts Claude Managed Agents sessions with the string shorthand, `agent="agent_abc123"`. That form, like an agent object with no `version`, uses whichever version of the agent is latest at the moment the session is created. Every edit therefore changed what was being measured. A reproducible run needs the session pinned to a known-good version, which in the Python SDK looks like this:

```python
session = client.beta.sessions.create(
    agent={"type": "agent", "id": "agent_abc123", "version": 3},
    environment_id=environment_id,
)
```

Versions are immutable, so each Friday's session now starts from the same configuration. Sessions that should follow the newest edits can keep the shorthand.